**A parsing error that doesn't say why the response stopped**

Truncated JSON makes Claude SDK structured output helpers raise: `pydantic.ValidationError` in Python and `AnthropicError` in TypeScript. This applies to `client.messages.parse()` and to stream helpers given an output format, and the error won't tell you the stop reason. You can catch it, or switch to `client.messages.create()` and inspect the stop reason before parsing. On models later than Claude 5.5, one cause is `schema_enforcement_failed`, checked here in Python on a `create()` response:

```python
if response.stop_reason == "schema_enforcement_failed":
    print(f"No usable output: {response.stop_reason}")
```